# Troubleshooting user profile data on Claude Platform

User profiles are the per-customer records, created with `POST /v1/user_profiles`, that let Anthropic attribute Claude API requests to your end customers. The problems below concern the data they hold.

**One customer has several `uprof_` IDs.** Each call to the create endpoint makes a new user profile, and a matching `reference_id` (your own ID for the customer) doesn't prevent that. Look for code that calls the endpoint more than once for a customer. Make the call a single time, before the first request that carries the ID, then store the returned ID and reuse it.

**Two user profiles share an email address, but their `email_hash` values differ.** You compute `email_hash` and `name_hash` yourself, with a function you pick, and Anthropic uses them to see which of your user profiles have a name or address in common. Values match only when computed identically. If one service hashes `Ana@Example.com` as typed and another lowercases it first, the outputs won't match. Use one function for all user profiles, with one treatment of case and whitespace.

**There seems to be nowhere to put the email address.** A user profile has no field for the address itself. Send `external_user_details.email_hash`.

**The customer's name can't be shared.** Omit `name` and send `external_user_details.name_hash` in its place. When you do send `name`, it should be the real-world name, which for a company means its legal name if you know it.

**A placeholder in `external_user_details` won't go away.** Values there can be replaced but not cleared. Replace the placeholder once you learn the real value, and change the creation code to leave unknown values out.